`go get github.com/anthropics/anthropic-sdk-go/bedrock` fetches the part of the Anthropic Go SDK used for calling Claude through Amazon Bedrock:

```bash
go get github.com/anthropics/anthropic-sdk-go/bedrock
```

One caution applies on the `bedrock-runtime` endpoint. The latest Anthropic SDK version defaults to API version `2026-10-21`, which Claude models numbered 4.6 or lower don't support on Bedrock and can answer with a 400 error. Projects calling those models should keep the SDK version they use and pin it.